Claude Max signup for a new user has six steps. The person visits claude.ai, creates a new account, and selects the Max plan option during the onboarding process. Next comes the choice of usage tier, either 5x or 20x, followed by entering payment information and confirming the subscription. These steps are for individual consumers; organizations should consider the Team and Enterprise plans.